**I never configured a timeout, so I figure my Rust calls to Claude can hang forever. Should I wrap them in my own timer?**

A limit already exists: in the Anthropic Rust SDK (in beta), a request times out after 10 minutes unless you set `timeout()`. That method changes the limit, and it is available in two places. On the client builder it sets the default for every request:

```rust
let client = ClientBuilder::from_env()
    .timeout(Duration::from_mins(1))
    .build()?;
```

On a single call it applies to that request:

```rust
let message = client
    .messages()
    .create(params)
    .timeout(Duration::from_secs(20))
    .await?;
```

Timeouts are among the errors that the SDK retries, up to two times by default, and `max_retries()` configures or disables those retries.